Priya's agent on the Claude API collects torque values and part numbers from bicycle repair manuals. A number recorded this week must read exactly the same next week, in a new conversation. She is weighing what it would cost to keep such notes between runs.

The Claude API's memory tool (`memory_20250818`), which lets an agent write to and read from a persistent `/memories` directory, fits the need. It gives cross-session persistence with lossless fidelity on whatever the agent chose to save. Anything the agent never wrote down is not covered, so Priya should say in her system prompt which figures belong in the notes.

Two costs come with it. Every read and every write adds tool-call overhead. Memory also gives no help with in-session context growth: the manuals read during a run still fill that run's window. For that, Priya needs tool-result clearing or compaction.